**Fixing ``Invalid `data` in `redacted_thinking` block`` on older Claude Code versions**

This 400 error means the Claude API refused a `redacted_thinking` block from an earlier turn. Before v2.1.282, Claude Code held on to the refused block, so each later turn failed with the same message. If you run v2.1.281 or earlier and see it on every turn, update and then resume the session:

```text
claude update
```

Should the error remain after that, run `/clear`, which starts a conversation that doesn't carry the block.